**When a feature mark in Claude Code needs a `reason`**

A plugin marking a feature use in Claude Code must supply a `reason` if the outcome is `sad` or `bad`, and must leave it out if the outcome is `ok`, where including one gets the entry refused. Those three words are the only values accepted for `kind`. The rule belongs to the `mark` call of the `telemetry` mod's `$.telemetry` noun, whose shape is:

```ts
$.telemetry.mark({ feature, kind, reason?, props? })
```